**Q: I usually write short relative paths in config files, so I put just `Desktop` as the folder for the Filesystem Server. Claude Desktop doesn't list the server. Could that be related?**

It could. File paths in `claude_desktop_config.json` must be absolute, not relative, and they must be valid. Invalid or relative paths are one of the things to check whenever a local Model Context Protocol (MCP) server doesn't show up in Claude Desktop. Write each directory out in full, with your own username. On macOS:

```json
{
  "mcpServers": {
    "filesystem": {
      "command": "npx",
      "args": [
        "-y",
        "@modelcontextprotocol/server-filesystem@2.4.1",
        "/Users/username/Desktop",
        "/Users/username/Downloads"
      ]
    }
  }
}
```

The Windows equivalents are `"C:\\Users\\username\\Desktop"` and `"C:\\Users\\username\\Downloads"`. Save the file, then quit Claude Desktop completely and start it again.